**`/claude-api`: two prompts for leaving extended thinking**

`/claude-api` accepts a prompt describing Claude API work on a project. For moving from extended thinking (a fixed `budget_tokens`) to adaptive thinking, one prompt carries out the migration and another checks what would break. The checking prompt ends with "Don't edit code."

Migrate:

```text
/claude-api migrate from extended thinking to adaptive thinking in this project, as https://platform.claude.com/docs/en/build-with-claude/extended-thinking/migration describes
```

Check:

```text
/claude-api check what moving off extended thinking changes in this project, as https://platform.claude.com/docs/en/build-with-claude/extended-thinking/migration describes. Don't edit code.
```